**Q: I lead a data engineering team. If we build an agent that answers business questions, where does Anthropic think the real complexity sits?**

Mainly in the ambiguity of the data, according to "How Anthropic enables self-service data analytics with Claude", the article Anthropic published on June 3, 2026. For self-service agentic business analytics, the authors reduce the central problem to two abilities: mapping a user's question to specific, up-to-date entities in the data model, and knowing the correct way of working with those entities. Their claim is conditional on getting this step right: "If we can do that, then the resulting execution and SQL becomes trivial."